`error.details.error_code` set to `case_closed`, on a 400 error from Anthropic's Safety Cases API (beta), signals that the Safety Case was already closed and that the request carried a valid response other than a repeat of the earlier one. Anthropic counts the first response only. It makes no difference whether that first response came in through the API or as a file. An identical resend doesn't trigger this error and returns 200 instead.